**Q: I blocked the cloud metadata endpoint for my Claude Code self-hosted sessions. The runner host has an instance profile with Bedrock access. Will Claude Code still pick it up?**

No. An instance profile's credentials are served from the cloud metadata endpoint, and when you deny sessions that endpoint outright, those credentials don't reach Claude Code either.

Choose a method that doesn't depend on the endpoint: a file-based web identity. Examples are IAM Roles for Service Accounts (IRSA) on Amazon EKS and a Workload Identity Federation credential file. A file-based web identity also renews itself, which helps because a session can outlive a credential. This applies to runners configured for Amazon Bedrock or Google Cloud's Agent Platform. Self-hosted environments are in public beta on Team and Enterprise plans.